Planning how a project or company should protect itself with patents is the purpose of one skill in the Patsnap IP Plugin, Patsnap's listing in the Claude marketplace. Recommendations such as technical directions and patent groups come from putting the user's existing patent coverage together with what competitors have been doing within set dates and countries. That skill is ip-portfolio-analysis.